**Our tool list comes out in a different order on each Claude API request, but it's always the same five tools. That can't hurt prompt caching, right?**

It does as much damage as any change can. Reordering the top-level tool definitions counts the same as adding or removing one: the tools, system and messages caches are all invalidated. Tools render first in the prompt, so nothing after them survives. Switching the model has the same total effect. Those two, tool-definition changes and model changes, are the only ones that force a full rebuild on every model. (A `thinking` or `effort` change can also clear all three tiers, but only on some models.) Emit your tools in a deterministic order so that the list is identical from one request to the next.